`find-surveys` and `show-survey` are two parts of Jotform's Survey Builder plugin for Claude. The first browses or finds survey forms. The second previews one selected survey and makes no changes to it. A preview is different from the survey's live link, which comes from `share-survey` rather than from `show-survey`.